People working in banking, consulting, accounting or sales may need to size a market, forecast a trend or assess risk. A listing in the Claude marketplace says those jobs can be done while staying inside Claude, and it extends the claim to other strategic workflows as well. The plugin described in that listing is IBISWorld.